Vertex AI's regional and multi-region endpoints have no match on Claude Models on Google Cloud (Anthropic managed), the Claude API that Anthropic operates and that is reached through a Google Cloud project. The location on that platform stays `global`. A team leaving Google-operated Vertex AI should therefore check where its data must be located before it starts the move. When inference has to run only in the US, every request to the Anthropic-managed platform carries this field in its body:

```json
{ "inference_geo": "us" }
```